**A variable that repository settings files cannot set**

Shell, user and managed settings can define it, but a repository's two settings files cannot. That split was introduced on October 5, 2026, when Claude Code version 2.1.290 took the ability away from both `.claude/settings.json` and `.claude/settings.local.json` inside a repository. The variable this rule applied to was `CLAUDE_CODE_DISABLE_ATTACHMENTS`.